**A retiree with a list of things she never picked up**

After forty years as a school secretary, Dolores wrote down what she still wanted to know. She wanted to cook a proper Roman pasta dish, understand the country her grandmother emigrated from, and keep up with a grandson who bounces around the driveway on a spring-loaded stick. Her bookmarks were a pile of half-read web pages.

Asking Claude, Anthropic's AI assistant, to teach her is a direct route, since learning something new is one of the things Claude is used for. Dolores can write, "Teach me how to make Pasta Carbonara," or "Teach me about 20th century Uruguayan history," or "Teach me how to ride a pogo stick." The range covers technical subjects as well. Her daughter, a data analyst, could ask Claude to teach her how to use a new library in Python.